Documentation and segregation are the third and fourth best practices in the reconciliation skill of Anthropic's finance plugin. Documentation means that every reconciliation should include the preparer, the reviewer, the date and a clear explanation of all reconciling items, the differences found between the balances compared. Segregation means that the person who reconciles an account should not be the same person who processes transactions in that account.